**Q: I'm the admin. I put our company marketplace's name in `pluginSuggestionMarketplaces`. Done?**

Not yet. `pluginSuggestionMarketplaces` is the Claude Code managed settings allowlist of marketplaces whose plugins can be suggested to users. For any marketplace other than the official Anthropic marketplace, the name has to be paired with a declaration of the marketplace's source, also in managed settings. You have two ways to declare it:

- as that name's entry in `extraKnownMarketplaces`
- as an entry in `strictKnownMarketplaces`

Either one meets the requirement. With the first option, a GitHub-hosted marketplace is declared like this:

```json
"extraKnownMarketplaces": {
  "your-marketplace": {
    "source": { "source": "github", "repo": "your-org/your-marketplace" }
  }
}
```

Only the official marketplace, `claude-plugins-official`, can be allowlisted by name alone.